**What can regulatory-legal hook into, and what happens if I haven't connected one of them?**

Three kinds of integration are supported by the regulatory-legal plugin in `anthropics/claude-for-legal`: regulatory feed subscriptions, document storage (Google Drive, SharePoint, Box) and Slack. During setup, the cold-start-interview skill has Claude check which connectors you have. Features whose connectors are in place will work. Where a connector is missing, the skill says the feature falls back to a manual alternative gracefully instead of failing silently. You don't need the full set, and Claude's report names the manual fallback for each integration it could not find.